The claude-automation-recommender skill in the claude-code-setup plugin (anthropics/claude-plugins-official) makes four plugin recommendations, where a plugin is a collection of skills that can be installed in Claude Code. It recommends anthropic-agent-skills, a core skills bundle, for general productivity. For document workflows it advises installing the docx, xlsx and pdf skills. Frontend development is matched to the frontend-design plugin, and building AI tools is matched to mcp-builder, which is for MCP development.